"I changed one string; what else is there?" asks the developer of a podcast show-notes generator. His Messages API calls pass through a gateway and reach Claude on a cloud platform, and he has just typed in a new model name.

Whatever model you start from, a move to Claude Opus 5.6 opens the same way. First confirm that your platform offers Claude Opus 5.6. Next update the model ID (`claude-opus-5-6`), along with any SDK, framework, or gateway that has to recognize it; here that includes his gateway.

Because he uses a cloud platform, he must also meet the data retention requirement for Claude Opus 5.6. That requirement applies equally to anyone who has ZDR (zero data retention). Changing the model ID alone is risky too: requests that worked on the earlier model can return a 400 error on Claude Opus 5.6.